A freelance developer built a support-ticket summarizer on Claude and needs to tell her client what each summary costs. She has been counting words in the tickets and guessing.

The Messages API already reports the real figures. Calls are billed by the token, a piece of the text that models process, and every response includes a `usage` block holding the exact token counts billed. An illustrative Claude Sonnet 5 call shows the shape:

```json
"usage": {
  "input_tokens": 780,
  "output_tokens": 41
}
```

She multiplies `input_tokens` by the model's input rate and `output_tokens` by its output rate, then adds the two. At Sonnet 5's rates as listed in August 2026, $2 and $10 per million tokens, this call comes to $0.0016 plus $0.0004, or $0.0020. Claude's pricing page has the rates that apply today.